**At what point do I need to pull in an Owner when I bring my own certificates to a Claude Enterprise MCP tunnel? Trying to book their time.**

You need an Owner (Owner or Primary Owner) when a newly created certificate authority (CA) is added to the tunnel. The proxy's server certificate must come from a CA that the tunnel trusts, and you add the CA together with the Owner. The timing depends on the option:

* **Your own CA:** Right after you create the CA, and before you give it to the setup component.
* **Your own server certificate:** After you create the CA and issue `tls.crt` and `tls.key`, and before you check the server certificate.

If you're reusing a CA that you created for the same option and it's active on the tunnel, you skip this step. Under **Your own CA**, reuse also requires that setup hasn't refused the CA.